Quotes at a moving company are built by a single agent whose instructions have swollen to cover furniture volume, truck sizing and parking logistics. The developer wants to split those jobs among focused helpers and still see what each one did.

A roster in Claude Managed Agents (beta) fits. It is the list of agents, `subagents.predefined_agents`, to which a lead agent hands well-scoped tasks. Members can be cheaper workers, or specialists carrying their own system prompts and tools. Each works in a session thread of its own, an event stream with separate conversation history, which the developer can list and stream.

```python
multiagent={"type": "multiagent_20261001",
            "subagents": {"type": "enabled", "predefined_agents": [...]},
            "workflows": {"type": "enabled"}}
```

The Python block above accepts up to 20 roster agents, and adding an `advisor` member gives the lead agent an advisor too. Dynamic workflows stay on for a team like this unless they were declined or cost must be kept down.